**Q: Since switching to Claude Haiku 5.5, our extraction job sometimes grabs something that isn't the extracted data. We haven't enabled anything new. Where do I look?**

Look at how the job picks the answer out of the response. Claude Haiku 5.5 has adaptive thinking on by default, meaning the model determines when and how much to think. A request that never mentions thinking can therefore get a response that opens with one or more `thinking` blocks.

Code that treats the first content block as the answer will pick up a `thinking` block in those cases. Skipping exactly one block is unreliable too, since there can be several. Select blocks by their `type` field instead of by position. This behavior is a change from Claude Haiku 4.5.